**`javascript_exec` off is not the same as no script**

`javascript_exec` can be switched off in Claude's browser toolset (beta, Python and TypeScript SDKs), yet a `javascript:` URL still runs script in the current page. A second scheme, `file:`, carries a different risk: it lets Claude read files on the browser host. Egress rules, the network restrictions on the container, stop neither of them. Since the SDK doesn't check schemes, your driver needs to refuse both unless you intend it to open them.